Full-length drafts pour out of a homemade test loop for a grant-writing assistant on Claude Fable 5.2. The developer only wants to learn whether edited histories invalidate earlier reasoning, yet each resent request generates pages of text that nobody reads.

That output adds nothing to the test. The Claude API decides the preserved-thinking check, which matches each replayed thinking block's `signature` against the system prompt, tools and earlier messages, before it produces the first output token. A replay meant only to exercise the check needs almost no output.

The Python probe `drop_block_probe.py` builds on this and caps `max_tokens` at 16 by default:

```text
python3 shared/preserved-thinking-migration/drop_block_probe.py captures/ --yes --json probe.json
```

The requests are still billed, and the cost estimate rests on their number and input size.